Salesforce in Claude works within the existing Salesforce permissions of the person using it. Each user of this Claude plugin signs in with their own Salesforce account, and the permissions that person already holds in Salesforce apply when they research accounts, check their pipeline, or update Salesforce from Claude. The claude.com changelog states this in its general availability announcement.